**Smallest update that turns the advisor off? I don't want to resend my whole subagent list.**

If the agent's `multiagent` block already has the `multiagent_20261001` type, you don't have to. Update the Claude Managed Agents (beta) agent and explicitly disable the advisor, the model its primary thread consults for guidance:

```json
{
  "multiagent": {
    "type": "multiagent_20261001",
    "advisor": {"type": "disabled"}
  }
}
```

On this type, any setting missing from an update holds its stored value, so `subagents` and `workflows` stay as they were. The same rule means that simply omitting `advisor` leaves the advisor in place. An update that changes an agent from the `coordinator` type behaves differently: it replaces the entire block, and omitted settings fall back to their defaults.